**Uncommitted changes at `--capacity 1` are safe, aren't they?**

*My Claude Code self-hosted runner uses `--capacity 1`, which reuses one clone, so I figure uncommitted edits just stay on disk and I can skip a save step.*

They won't last. At `--capacity 1`, the reused canonical clone is hard-reset or cloned again when the next session starts. Higher capacity doesn't help: above one, the runner deletes the per-session worktrees right after the `post-session` hook returns. Uncommitted tracked changes are lost on both paths. That makes `post-session`, the lifecycle hook that runs between the Claude Code child's exit and workspace teardown, your only chance to save them, typically by pushing a snapshot branch. Self-hosted environments are in public beta on Team and Enterprise plans.